**Troubleshooting: the AI model ignored or forgot something I told it**

These symptoms trace back to the context window, the fixed-size workspace an AI model can attend to. Claude Academy's AI Capabilities and Limitations course calls this property Working Memory. Its limitation zone covers very long documents or conversations, expectations of continuity across sessions, and critical details buried mid-input.

**Symptom: I corrected the model yesterday, and a new conversation repeats the mistake.**
A model does not learn from your corrections. It responds only to what its context holds at the moment. Unless a feature such as memory or a project carries context over, a brand-new conversation starts from zero, whatever you taught the model earlier. State the correction again, or put it somewhere that carries over.

**Symptom: an instruction inside my long document was not followed.**
This may be the "lost in the middle" risk, where a model misses an important instruction placed midway through lengthy material. To check, ask a question whose correct answer depends on that instruction. Then move the instruction to the very top of the document, ask the same question again, and compare the two answers.

**Symptom: a very long conversation went well and then suddenly did not.**
The window's limit acts like a cliff. Other properties of AI models decline gradually, but this one works until it doesn't. The failure is silent truncation, meaning that material is cut off, and a warning does not always appear. If the model seems unaware of something important from earlier in the exchange, supply it again.